"Extending your agent" is a part of the Claude Academy course Claude Platform 101, and it contains four lessons. They appear in this sequence: "Built-in tools", "Skills", "MCP" and "Context management". In the course outline, this part follows "Teaching your agent" and precedes the part titled "Managed Agents".